**What does `.claude/approvals.yml` actually do? I found one in a repo I just joined.**

That file is the policy file for Claude Approvals. It tells Claude Approvals two things: who has to approve a pull request, and when Claude itself may approve one.

Structurally, it's a list of rules. Every rule points at a set of files through its `paths` key and then states what a pull request touching those files needs, for example how many people must approve it. A single rule looks like this:

```yaml
  - purpose: "A change in a .claude folder takes two people."
    paths: ["**/.claude/**"]
    nested: inherit
    verdict: { claude: comments, seats: 2 }
```

Here the `paths` pattern picks out files under any `.claude/` directory, and the `verdict` asks for two people.